**Q: Where does the pia-generation skill in the privacy-legal plugin get my team's way of doing assessments?**

It comes from the plugin's configuration file. The pia-generation skill, part of the privacy-legal plugin in Anthropic's claude-for-legal repository, tells Claude to read the `## PIA house style` section of this file:

```
~/.claude/plugins/config/claude-for-legal/privacy-legal/CLAUDE.md
```

That section records four things about how the team handles a Privacy Impact Assessment (PIA): what triggers one for this team, the structure template extracted from the seed PIA, the typical depth, and who signs off. The seed PIA is the one assessment the team is happy with and hands over during the plugin's cold-start interview, so that the plugin can learn the house format.